# Postmortem: declined Claude Fable 5.2 requests counted as successes

**What happened.** A script that calls the Claude Messages API over raw HTTP with `claude-fable-5-2` treated every HTTP 200 as a finished answer. Some of those responses were declines, and the error monitor never saw them.

**Cause.** Safety classifiers on Claude Fable 5.2 may decline a request. The decline is not an HTTP error: the status is 200 and `stop_reason` is `"refusal"`. The script also sent no `fallbacks` parameter. Refusal fallbacks are opt-in, so each declined request stopped there.

**Fix 1: opt in.** With a server-side fallback, the API responds to a policy decline by re-running the same request on another model within the same call. Sending the parameter and its beta header by default is the recommendation for `claude-fable-5-2`, apart from the Batches API, which rejects it, and Amazon Bedrock, Vertex AI and Microsoft Foundry, where it is unavailable.

```bash
response=$(curl -s https://api.anthropic.com/v1/messages \
  -H "Content-Type: application/json" \
  -H "x-api-key: $ANTHROPIC_API_KEY" \
  -H "anthropic-version: 2026-10-21" \
  -H "anthropic-beta: server-side-fallback-2026-07-01" \
  -d '{
    "model": "claude-fable-5-2",
    "max_tokens": 16000,
    "fallbacks": [{"model": "claude-opus-4-8"}],
    "messages": [{"role": "user", "content": "Hello"}]
  }')
echo "$response" | jq -r '.model, .stop_reason'
```

We chose `server-side-fallback-2026-07-01` because it covers both this array form and the scalar `fallbacks: "default"`. The `server-side-fallback-2026-06-01` value works for the array only, and any other `server-side-fallback-*` value gets a 400.

**Fix 2: keep checking `stop_reason`.** The fallback model can refuse as well, so `"refusal"` on the final response now means the entire chain declined. The script records that case as unanswered and stores `model`, which names the model that produced the message.